**Planning memo: one Google Cloud project or several for our Claude workloads**

Our product runs on Claude Models on Google Cloud (Anthropic managed), with one workspace for each customer. A workspace is a grouping of resources inside an Anthropic organization. We are adding an experimental service that must not reach customer resources.

**Option A: add a workspace to the existing project.** Workspaces in one project keep resources apart, which helps with organizing them. They place no limit on who can read, use or manage those resources, so this option fails the requirement.

**Option B: create a second project.** Resources that certain people or services must not reach belong in a separate project. The cost is setup work. Every Google Cloud project has its own Anthropic organization, so we go through the account setup again in the new project, beginning at step 2 (enabling the services).

**Recommendation.** Choose option B for the experimental service, and leave the customer workspaces where they are.

**Remaining risk.** On this platform a request names its workspace in the base URL, and separation among our customer workspaces depends on the application sending the right workspace ID. The routing code therefore needs careful review.

**Comparison raised in discussion.** Claude Platform on AWS selects the workspace with the `anthropic-workspace-id` request header instead. There, identity and access management (IAM) policies that name a workspace's Amazon Resource Name (ARN) can confine each IAM principal to one customer's workspace. A Claude Console session on AWS still covers the whole organization, and some Console pages bypass IAM checks.